Someone who needs a WhatsApp, Slack or Messenger message written, or an email ready to go in their phone's mail app, can get it from a conversation on any Claude plan. The drafted text goes through the default messaging app or a third-party one, and emails open in the device's email app already filled in. This is the messaging and email feature of Claude on Android, and it works without Claude having direct access to contacts.